**`bill_to: "user_profile"` from the operator service account**

`bill_to: "user_profile"` is the `billing_policy` value that your operator service account sets to bill a Linked billing customer. The request also names the customer's user profile, and by default it needs no access token from that customer. Any linked customer can be billed this way, and it continues to work after the customer's access token has expired. This default is known as operator-only authentication. It belongs to Linked billing in Claude Platform OAuth, a Beta Service.